Marcus runs a neighborhood book club newsletter and wanted to add a short note for members who use Claude. He needed a quick list of what changed when Anthropic revised its Consumer Terms of Service in 2024.

Anthropic's summary of the update that took effect April 15, 2024 named four key changes, which fit a four-item note:

1. Enhanced clarity: the terms were reorganized and simplified.
2. An updated definition of "Providers," which came to include Anthropic's affiliates, licensors, distributors, and service providers.
3. Clarified terms on software updates, including that Anthropic may offer automatic updates.
4. Clarified terms on open source software, which Anthropic's software may include.

Marcus can cite the Claude Help Center article "Terms of Service Updates" for this list. He should describe the four items as key changes from a summary, since Anthropic pointed users to the full terms.